# Questions and answers: what the month-end close leaves alone

The month-end-prep skill in Anthropic's Small Business plugin reads from expense and payroll systems to build a close packet, the document forwarded to accountants and lenders. It also sets limits on what it changes, counts and repeats.

**Can the close approve a bill in Ramp?**
It does not, even though Ramp is capable of writing. Approving a bill, or marking it ready to sync, is the job of the `ap-processor` skill and sits behind that skill's own payment gate. The close only reads Ramp's card spend, bill status and account balances.

**Could it alter anything in Expensify?**
No. Expensify is read-only search covering expenses, reports, receipts and approval states. Its has-receipt filter reveals the substantiation gap, the expenses that lack an attached receipt, which makes a packet line an accountant will actually use.

**What if a reimbursement shows up in both systems?**
Ramp reimbursements overlap Expensify, and they are counted once.

**Does a Gusto payroll run that has not been processed count toward the month?**
It is excluded. The skill regards an unprocessed run as a plan and not a payment, and assigns it to the `payroll-prep` skill.

**Are all contractors covered by Gusto's contractor payments?**
Only US contractors are covered. The skill says to state this in the footnote when the contractor row is non-zero, and to say it is absent when the business pays international contractors.

**Will individual pay details appear in the packet?**
They never do. The payroll connector returns employee names, rates, hours, deductions, home addresses and per-person amounts, but the close has no need for them and does not reproduce them.